**Q: I'm a wet-lab biologist who has barely touched a chatbot. I assume Claude Academy's scientist course is meant for bioinformaticians who already use AI every day. Should I skip it?**

No, you are squarely in its audience. AI Fluency for Scientists (beta) on Claude Academy is written for working scientists in the life sciences, and that covers bench, computational and clinical scientists alike. Computational researchers are one of three groups it serves, and bench scientists like you are another. It also requires no AI experience, so having barely used a chatbot is not an obstacle. Its opening section begins with planning how you will collaborate with an AI and which data you are comfortable sharing.